**Q: I'd like to include sample inputs and outputs in my Claude prompt, but I haven't written any and I dread keeping them organized. Does the Anthropic Console help with that?**

It helps with both problems. The example management feature, announced by Anthropic on October 14, 2024, lets you manage multi-shot examples (several examples included in one prompt) in a structured format directly in the Console's Workbench. That structure makes it easier to add new examples as clear input/output pairs, or to edit existing ones to refine response quality. For a prompt like yours, which has no examples yet, there is Claude-driven example generation: Claude can automatically create synthetic example inputs and draft outputs for you.